**Code Mode and UserPromptSubmit hooks (Claude Code 2.1.328)**

Code Mode, the Claude Code feature in which Claude runs scripts that make tool calls, stopped running UserPromptSubmit hooks on scripts' output in version 2.1.328. The change covers managed UserPromptSubmit hooks as well. Anyone who needs to redact a script's output should use a PostToolUse hook with `updatedToolOutput`.